**`next_page` in the List Connector Request Requesters response**

`next_page` is the top-level pagination token in the response of the Claude API's List Connector Request Requesters endpoint, which lists the members who asked for one directory connector. It is a string or null. Passing its value as the `page` query parameter in the next request retrieves the following page of requester entries:

```bash
curl "https://api.anthropic.com/v1/organizations/connector_requests/$DIRECTORY_CONNECTOR_ID/requesters?page=$NEXT_PAGE" \
    -H 'anthropic-version: 2026-10-21' \
    -H 'anthropic-beta: ce-connectors-2026-09-16' \
    -H "Authorization: Bearer $ANTHROPIC_API_KEY"
```

The beta header shown is required. Only Claude Enterprise organizations without HIPAA readiness enabled can use the endpoint.